**Authenticating a memory store deletion on Amazon Bedrock**

AWS credentials authenticate Anthropic's sample curl call for permanently deleting a memory store through the Claude API on Amazon Bedrock. The access key ID and secret go in `--user "$AWS_ACCESS_KEY_ID:$AWS_SECRET_ACCESS_KEY"`. The session token travels in the header `x-amz-security-token: $AWS_SESSION_TOKEN`. Signing is requested with `--aws-sigv4 "aws:amz:$AWS_REGION:bedrock"`, which includes the AWS region. Together these options apply AWS Signature Version 4 to a request for the beta Delete a Memory Store endpoint.